Reviewing a pull request for a contract-management product, Mei notices that any OAuth client can obtain the new permission that changes who a customer's tenant trusts for sign-in from Claude. It is also bundled into the default grant.

Both break the rules of express admin setup in Enterprise Managed Auth (Claude Team and Enterprise plans), where an administrator registers a trusted issuer by clicking **Connect** in Claude. The scope, `ema_issuer:manage`, is meant for Claude only. The authorization server issues it solely to the client registered for Claude or to this client ID:

```
https://claude.ai/oauth/mcp-oauth-client-metadata
```

If the server lists `private_key_jwt`, the `/confidential_client` form of that URL also qualifies. The client ID and the redirect URI must each be matched in full, and the scope is never granted unless it was requested.